`betaZodTool()` is the recommended helper in the Anthropic TypeScript SDK for defining tools for the beta tool runner, which automates Claude's tool-use loop. It gives type-safe definitions with Zod validation and requires Zod 3.25.0 or higher. Its argument contains `name`, `description`, an `inputSchema` built with `z.object()`, and an async `run` function.

```typescript
import { betaZodTool } from "@anthropic-ai/sdk/helpers/beta/zod";
import { z } from "zod";

const getWeatherTool = betaZodTool({
  name: "get_weather",
  description: "Get the current weather in a given location",
  inputSchema: z.object({
    location: z.string().describe("The city and state, e.g. San Francisco, CA")
  }),
  run: async (input) => {
    return JSON.stringify({ temperature: "20°C", condition: "Sunny" });
  }
});
```